**Q: Claude found a real bug in my pull request. After I fix it, do I need to close the comment by hand? Anything else to watch for?**

Change the code and push. With Code Review, the managed service where Claude reviews GitHub pull requests, the next review of that pull request resolves its own earlier thread when it judges the issue fixed. The thread closing depends on that judgment, so a push alone doesn't guarantee it.

There is one precaution to take first. If PR Steward is on the pull request, it can push a fix of its own for an Important finding (a bug that should be fixed before merging). Pull the branch before you start working, so you begin from whatever it may have pushed.